**Which Pitch tools actually build or change a deck? I want the exact names.**

The Pitch plugin for Claude, listed in the Claude marketplace, includes these tools for building and editing presentations:

```
create-presentation
create-presentation-with-variables
add-slide-from-template
compose-slide
delete-slide
create-theme
```

Going by their names, the first two make a whole presentation, the next three work on individual slides, and `create-theme` makes a theme. The variables version echoes the listing's statement that Pitch can fill in variables from your data for precise results, which the listing gives as an alternative to creating what you describe in your template's style.